`EnumSchema` is the final union type in SEP-1330, the Model Context Protocol (MCP) proposal on elicitation enums created 2025-08-11. It rolls single-select, multi-select and legacy schemas into one. Its multi-select member, `MultiSelectEnumSchema`, is itself a union of the variety with plain values and the variety with display titles.

```typescript
export type MultiSelectEnumSchema =
  UntitledMultiSelectEnumSchema | TitledMultiSelectEnumSchema;

export type EnumSchema =
  SingleSelectEnumSchema | MultiSelectEnumSchema | LegacyEnumSchema;
```

These TypeScript definitions show the design as accepted. For authoritative requirements, the current MCP specification applies.